A technician can't find a new employee's Claude data in the usual place, although the app opens fine. The security log shows that `claude-make-data-folder.exe` was blocked.

Claude Desktop on third-party (3P) runs that program to create the application-data directory for a user with no data yet. It does so in version 7.37095.0 or later, on Windows 10 version 21H2 or later and on Windows Server 2022, except with the Microsoft Store package. When endpoint security software blocks the program, the app still opens and keeps that user's data inside the app package, under:

```
%LOCALAPPDATA%\Packages\Claude_pzs8sxrjxfjjc\
```

Allowing the program afterward doesn't move this employee's data, so the technician should look for it there. The program is in the installed app's `resources` folder, and its publisher is `Anthropic, PBC`.